# Review: a draft on-call table for MCP tunnel setup errors

A teammate proposed this table for failures of the MCP tunnel setup component in Claude Enterprise:

```text
any 400                           -> run setup again
any 403                           -> run setup with a new token
503                               -> run setup with a new token
Each tunnel has its own domain    -> edit the domain
this release runs chart 2.x, ...  -> upgrade
```

**Row 1 hides several causes.** A 400 for an archived tunnel needs a new tunnel, since archiving is permanent. That case can follow a cleanup at the limit of 10 tunnels, because removing a tunnel archives it. A 400 for a disabled or revoked customer-managed encryption key needs the key turned on again, and a 400 for the organization's configuration goes to the Anthropic account team.

**Row 2 is right only for `Permission denied`.** That message means another API key was stored, or the plan or compliance configuration rules out tunnels. `Tunnel management API is not enabled` goes to the account team. Any other 403 calls for checking organization restrictions such as the IP allowlist and Tenant Restrictions, and a new token changes nothing.

**Row 3 should keep the token.** After a 503, run setup again later with the same one. Add a new-token row for `it has no credential`.

**Row 4 guesses.** Compare the tunnel ID as well as the domain with the tunnel's page in claude.ai, and fix the wrong one. If both match, the wrong value is one that setup stored.

**Row 5 omits a choice.** For `this release runs chart 2.x, and this is chart 3.x`, chart 3 (`tunnel` in the address) requires the research preview upgrade with a new `values.yaml`. Staying on chart 2 means using the `mcp-tunnel` address, regardless of install name, without `tunnel.connectTokenSecret`.